`/litigation-legal:legal-hold` in the litigation-legal plugin (anthropics/claude-for-legal on GitHub) issues or refreshes a legal hold, which is a notice to preserve material. It drafts the hold memo, updates the log and schedules a refresh. The same plugin offers `/litigation-legal:portfolio-status`, a rollup across the active portfolio that reports risk distribution, upcoming deadlines and stale matters.